Several admins at a consulting firm can set up shared collections of plugins for staff, and Farah, who writes the internal newsletter about Claude, usually learns of a new one weeks late. She asks a developer for an automatic list.

Such a collection is an organization marketplace, and Anthropic's Compliance API logs its creation. The `marketplace_created` activity records that an admin created an organization marketplace:

```
GET /v1/compliance/activities?activity_types[]=marketplace_created
```

Every such record carries `marketplace_id`, a required string that holds the tagged ID of the marketplace, so the developer can use it as the key of the list. The required `actor` field shows who created it. The `marketplace_deleted` activity also carries `marketplace_id`, which lets the same job remove marketplaces that an admin later deleted.